Revenue of $3.2M and 850 customers appear in both the slide deck and the PDF report of one Claude Cookbook example because those numbers are typed into each prompt. Neither step reads them from the Excel workbook generated earlier, and neither receives that output. Every document comes from an independent call that names a single Skill and carries its own prompt. That is how the automated Skills pipeline works in the financial applications notebook published October 15, 2025.